A trainee in his first month at an advisory firm asks why the institution that holds a client's accounts can't also tell him whether the portfolio beat its benchmark. The `/pre-meeting` skill in Anthropic's Claude for Financial Advisors plugin draws the line this way. The custodian (for example Schwab) holds the accounts and is the legal record of what is in them, but it computes nothing on top. It gives no performance vs. benchmark, no target allocation and no drift. The skill gets those figures from a different source, the portfolio platform (for example Orion Connect, Addepar or Envestnet/Tamarac), which it reads for performance vs. benchmark and for allocation vs. target and drift.